# Questions and answers: Git setups that break `/security-review` in Claude Code

**Why does `/security-review` work in a full clone but fail in a CI checkout?**
The command diffs your branch against `origin/HEAD`, a local ref for the `origin` remote's default branch. Git makes that ref only if the remote advertises a default branch and the fetch refspec covers it. A full `git clone` of a remote with commits qualifies, while single-branch and CI checkouts fetch too narrow a refspec.

**Which other setups lack the ref?**
It is also missing when the remote's server-side HEAD points at a branch nobody pushed, when there is no `origin` remote, and when `origin` was never fetched.

**How do I repair a single-branch clone?**
`git remote set-head origin <default-branch>` needs the tracking ref `origin/<default-branch>` to exist locally. If the default branch is `main` and the clone lacks it, run these commands and then rerun `/security-review`:

```bash
git remote set-branches --add origin main
git fetch origin
git remote set-head origin main
```

**What if there is no remote, or it is empty?**
Add one with `git remote add origin <url>` and fetch before creating the ref. For an empty remote, run `git push -u origin HEAD` first and name the pushed branch in set-head. Expect an empty diff until your branch diverges, since `origin/HEAD` then points at what you just pushed.

**Is `Shell command failed for pattern "..."` specific to this command?**
No. Claude Code shows it for any skill that injects dynamic context, and a failed injected command aborts that skill's invocation. A related message, `Shell command permission check failed for pattern "..."`, appears before the command runs, when its permission check didn't allow it.